Deciding who may share artifacts outside the organization is an admin decision on Claude Team and Enterprise plans. So is deciding which templates are available to members. An artifact is a piece of content Claude makes that can be edited and shared, and both of these choices are made through the admin settings for artifacts on those two plans.